**A colleague insists that customer profiles can only be created in a Claude API organization, whichever cloud serves the traffic. True?**

Only for Microsoft Foundry. User profiles, the records that register end customers so requests can be attributed to them, have two possible homes for Amazon Bedrock and Vertex AI traffic: a Claude API organization, or an organization on Claude Platform on AWS. Profiles for Foundry traffic are created in a Claude API organization, and attribution there covers only deployments hosted on Anthropic.

Whichever home you pick, link the cloud side to it before sending an ID: the AWS account for Bedrock, the Google Cloud project for Vertex AI, or the organization that holds the Foundry resource. On Bedrock, only some models and endpoints take the ID.